**`/fork` isolation instructions (Claude Code v2.1.221)**

`/fork` copies a Claude Code conversation into a new session that appears as a row in agent view, the research-preview screen opened with `claude agents`. In v2.1.221, Claude Code began instructing the copy to isolate its work from the original session's. The copy was told to create a git worktree of its own before making code changes, to stay out of the original session's worktree, and to base a new branch on the original's branch when its task built on that work. Further conditions govern exactly when this applies. Earlier copies received no isolation instruction.